A cancer registry abstractor is tired of a spreadsheet that gives each finding a single status column. A note may say that a condition was denied, happened long ago, and concerned a relative, and one cell cannot hold all of that.

The clinical-note-extract skill, in the healthcare plugin of Anthropic's GitHub repository anthropics/healthcare, records a clinical finding's relationship to the patient on three independent assertion axes instead of one label. `presence` says whether the finding is there, `temporality` says when it applies, and `experiencer` says whose finding it is. Their defaults are `present`, `current` and `patient`. The skill's assertion-classes reference says to set only the axes that the note moves off default and to omit the rest. "Patient reports nausea." moves none of them, while "Denies chest pain." moves only `presence`, to `absent`.